Reading an `Int` straight from a response spares an app from digging the number out of prose. The beta Swift package Claude for Foundation Models, which targets the OS 27 betas, supports this through structured outputs, provided that the model lists structured output among its capabilities. Declare the struct, describe each field with `@Guide`, annotate the type with `@Generable`, and hand it to `session.respond(to:generating:)`:

```swift
@Generable
struct Trip {
  @Guide(description: "Destination city") var destination: String
  @Guide(description: "Length in days") var days: Int
}

let response = try await session.respond(to: "Plan a trip to Lisbon.", generating: Trip.self)
print(response.content.days)
```